A deleted Claude Tag domain entry no longer has any say over the hosts it named. From then on, the other domain entries, the credentials, and the environment (the sandbox that Claude works in) settle whether Claude can reach those hosts. This holds for allow entries and block entries alike, and removing either can leave Claude with wider access, since the environment might permit requests that the entry used to stop. Deletion is part of the Claude Tag API, which is in beta for Claude Enterprise organizations only.